Keep the Owner-created setup token ready to paste if you are replacing a setup-created certificate authority (CA) on a Docker Compose install of a Claude Enterprise MCP tunnel. The run below stores a CA and the proxy's server certificate in `data/`; any CA already there is retained, which is why the old one is deleted beforehand. Look for `init completed successfully` as the log's last line. In the deployment directory, launch the `setup` service like this:

```bash
(
  printf 'Setup token: '; read -rs API_TOKEN; echo
  export API_TOKEN
  docker compose run --rm -T -e API_TOKEN setup </dev/null
)
```